**Where quote-build records its caveats**

The quote-build skill in Anthropic's Claude for Manufacturing plugin assigns each caveat a place, so an estimator reviewing Claude's work knows where to look.

**The exclusions list** holds commercial-term issues. Payment, freight, packaging and liability terms stated on the intake form pass into the quote unchanged. For a term that is null, the skill has Claude use the plant's standard and name that assumption here, while keeping the row in the missing register. A stated term that `customer-inquiry-intake` flagged as conflicting with the plant's standard brings its flag here as well, because arriving at the quoting step does not resolve it.

**The assumptions** note when Claude went ahead despite a `recommendation` of `no_bid`. That value is advice and decides nothing, and Claude proceeds only when the estimator says to. The assumptions also carry a plain statement of what is quoted when a tolerance is tighter than the plant has shown it can hold.

**The internal sheet** carries the full capability flag. Before any price, Claude brings forward the form's `constraint_violations` and compares every tolerance on the geometry estimate with demonstrated capability in the Plant context, the plant's configuration block. A tolerance tighter than the plant has demonstrated on that process is listed by name, value and capability. The skill's reasoning is that pricing first and flagging afterward is how a plant commits to a tolerance it has never held.

**The figures block**, defined in `shared/computed-figures.md`, holds order-history counts: total orders, orders for this customer, closed work orders and their date range. Each is a filter run in code and is stored with that filter, since a count recalled from memory drops an order, often the customer's own.